**After triaging a demand letter with the litigation-legal plugin, the write-up and the letter itself should end up in the same folder, right?**

Yes. The `/demand-received` skill in Anthropic's claude-for-legal litigation-legal plugin tells Claude to put both in an `inbound` subfolder named for the demand's slug, its short identifier. The triage is written to `triage.md`, and the incoming letter is copied or linked beside it as `incoming.[ext]`:

```
~/.claude/plugins/config/claude-for-legal/litigation-legal/inbound/[slug]/triage.md
~/.claude/plugins/config/claude-for-legal/litigation-legal/inbound/[slug]/incoming.[ext]
```

Because the skill allows either copying or linking, the file in that folder may be a link to the original letter instead of a duplicate.